A developer has built a recipe-suggestion app on Claude and wants to rewrite its prompt, but has no script that runs test cases and scores the answers. An eval is a set of inputs, a way to run the app on each one, and a way to grade each output. The program that drives this is the runner.

When a project has no runner to adapt, the claude-api skill supplies a starting point: `shared/evals/report/runner-scaffold.mjs`. The developer, or the coding agent helping them, copies that file into the project repo and fills in three functions:

- `loadCases` for the input examples
- `runCase` for running the app against a case
- `gradeCase` for grading the output

The scaffold already has resume, backoff and a per-case wall-clock ceiling, so the recipe-specific work stays in those three functions.